**A value typed from memory**

Odile administers developer tools for a design agency. While filling in a shared Claude Code configuration from memory, she typed `"allow"` as the value of one option, because the word seemed natural. Claude Code then showed a configuration warning:

```
"crossSessionInbound" must be one of "accept", "hold", "refuse"
```

The `crossSessionInbound` setting in Claude Code takes exactly three values: `"accept"`, `"hold"` or `"refuse"`. Any other value produces this configuration warning, and that includes near-synonyms such as `"allow"` or `"deny"`. To resolve it, Odile finds `crossSessionInbound` in the settings she edited and replaces `"allow"` with one of the three listed words, spelled as the warning shows them. She had meant `"accept"`, so she enters that.